**Q: Our handler for `schema_enforcement_failed` never triggers on Amazon Bedrock. We see 400s, so I assume we're building malformed requests?**

A 400 here can come from a valid request. On Claude Opus 5.6 and Claude Sonnet 5.6, structured output that never matches its JSON schema normally yields a 200 with `stop_reason: "schema_enforcement_failed"`. On Amazon Bedrock the same failure arrives as a 400, or as an `error` event when you are streaming.

That `error` event shows up in one more situation: on a message thread, a stream that has already sent part of the tool call also ends with it.

In these cases the request itself is valid. Discard the output and send the failure down the same path as the stop reason, running none of its tool calls.